"Day in the Life" is a live segment of Anthropic's Virtual Claude Workshop. It follows one business leader using Claude through a single continuous morning, which Anthropic describes as "a real workday, not a demo sandbox." Four scenarios make up the morning: a brief pulled from Slack and Salesforce, a variance analysis the CFO needed by noon, a board deck, and an internal tool that Engineering said it could not get to that quarter.